A vault, in Claude Managed Agents (beta), holds stored OAuth credentials, and `vault_ids` is how a session points to one. Supply the parameter when creating the session if the agent uses MCP tools that require authentication. Anthropic then handles token refresh for you. SDK spellings differ: Java uses `vaultIds`, PHP uses `vaultIDs`, C# uses `VaultIds`, and Go uses `VaultIDs`.